**Questions about tokens, caching and credits in Claude Code**

*Why did token totals in the Stats panel change after an update?*
Claude Code 2.1.221 (August 4, 2026) began counting cache tokens in the panel's totals. It also added a breakdown into four categories: input, output, cache read and cache write. Totals from before and after that version count different things.

*Did auto mode's permission checks get cheaper?*
In auto mode a classifier makes permission decisions. Version 2.1.221 reduced the prompt-cache cost of those checks by reusing the cached conversation prefix from one decision to the next. The same release fixed a timing issue: changing permission mode while a check was pending began to prompt the user reliably, where a stale result could have been applied before.

*What happens when usage credits run out in fast mode?*
Fast mode used to fail silently when credits were exhausted in the middle of a session. Version 2.1.221 changed it to report the condition on the stream.

*Can a Claude model with a native 1M context window be kept to 200K?*
The environment variable `CLAUDE_CODE_DISABLE_1M_CONTEXT` does this through auto-compaction. Version 2.1.223 (August 6, 2026) extended it from a fixed list to every Claude model with a native 1M window. If auto-compaction isn't holding the session to 200K, a warning appears at startup, so that message is the sign that the limit is not in effect.